**Acceptance checklist: full TLS inspection of an MCP tunnel**

Use this list when a forward proxy intercepts TLS for the Claude Enterprise MCP tunnel stack and the organization has chosen to inspect all connections. The alternative is to exempt the tunnel client from interception.

**Understand the exposure.** With full inspection, the forward proxy can read both tokens, the connect token and the setup token. It can also send requests of its own to your MCP servers.

**Relay hostnames.** The tunnel client, `tunnel-client`, keeps long-lived connections on TCP 443 to `elm.relay.anthropic.com` and `maple.relay.anthropic.com`. It uses WebSocket, and every call shares the connection. For these two hostnames, confirm each item:

- The WebSocket upgrade over HTTP/1.1 is allowed.
- The `Authorization` header and the `X-Relay-*` headers arrive unchanged.
- Binary messages as large as 128 KiB are accepted.
- Each binary message, ping, and pong is forwarded with no added delay.

**Items shared with the exemption option.** These are required under either choice:

- Requests from the setup component to `api.anthropic.com` keep their `anthropic-beta` header unchanged.
- The proxy's logs never record the `Authorization` header.
- Where the organization uses Tenant Restrictions, Claude's network-level access control, `api.anthropic.com` stays under interception, and the Tenant Restrictions list includes the organization that owns the tunnel.